A furniture store's support agent, built on the Claude API, asks a manager to approve a refund and reads the customer's inbox thread while it waits. In testing, an email saying "Refund approved" led the agent to act as though the manager had answered.

This is a known risk with async tools, where Claude keeps working while a call runs and the result arrives later. During that time, text in another tool's output can look like the pending call's result, and Claude sometimes treats it as the real one. If nothing else checks, the money goes out.

The Claude API can't prevent this, so the store's application has to plan for it. The function behind the refund tool should refuse to pay until the store's own records, written by the approval system, show that the manager approved that refund.